Three situations make the Claude Agent SDK read a transcript back from a `SessionStore`. A query sets `resume`; a query uses `continue: true` and the newest stored session is resolved; or session listing falls back from `listSessionSummaries` and reads each session once. In the first two cases the read happens before the subprocess spawns. All three go through the store's required `load` method, which signals an unknown session by returning `None` in Python or `null` in TypeScript. The Python form is:

```python
async def load(self, key: SessionKey) -> list[SessionStoreEntry] | None: ...
```